To track down missing engagement context in a Zoom Contact Center app, begin with the context the app is running in. After that, look at whether the engagement APIs and events appear among the capabilities, and finish with the app manifest and its feature toggles. This order of checks comes from the entry "Engagement Context Missing" in "Common Drift and Breaks", the troubleshooting guide in the Contact Center skill of the Zoom plugin for Claude.